Learning and exploration tasks, such as drawing up concept maps, looking at knowledge gaps, and scope mapping, form one common type of playground. A playground here means a single-file interactive HTML explorer that produces a prompt to copy into Claude. The Playground plugin in Anthropic's claude-plugins-official repository handles this type with its template named concept-map.